Sometimes a session reveals that context was missing, and what was learned during it should be captured in CLAUDE.md. Anthropic's CLAUDE.md Management Plugin, in the `claude-plugins-official` repository, covers this case with a command that is run as the session ends and records the current session's learnings in CLAUDE.md. The command to type is:

```
/revise-claude-md
```